**`url_policy`, `file_policy` and the state report: browser-only**

`url_policy`, `file_policy` and the state report belong to Claude's browser toolset class, which is in beta in the Python and TypeScript SDKs. The computer toolset class has none of them.

- `url_policy` (TypeScript: `urlPolicy`) is your URL policy. The SDK calls it before each `navigate` to a URL, and it sees no other traffic.
- `file_policy` (TypeScript: `filePolicy`) sets upload roots and download path exposure.
- The state report comes from the `_browser_state` method in Python and from `browserState` in TypeScript.